Claude Cowork, where a person delegates tasks to Claude, is available in three places: the Claude desktop app, the web, and the Claude mobile app. These surfaces do not have equal reach. Only the desktop app lets Claude work directly with files stored on the user's computer. A Cowork task launched from the web or a phone can use connectors (links to apps such as email or cloud storage), but it cannot reach local folders.